**Planning question from a platform engineer: could a routine minor bump of `anthropic` quietly switch our Python services to a different Claude API version?**

It won't. The Claude API version used by the Anthropic Python SDK follows the major version of the package, and the minor number plays no part. Requests use the API version that was current when that major version was released, so changing API versions takes a deliberate install of a new major release. Moving to 2.0.0, the first release on `2026-10-21`, is such a step. Minor bumps still deserve testing for another reason: the SDK may ship certain backward-incompatible changes in them, such as changes to static types or to undocumented internals.